**Why a Claude Code install may never connect**

Corporate firewalls and proxies that block `downloads.claude.ai`, TLS/SSL problems, and regional network restrictions can each stop Claude Code's installer from connecting to its download server. For a regional restriction, a VPN or a different network is the thing to try. You can recognize a failed connection by any of three signs: the test request `curl -sI https://downloads.claude.ai/claude-code-releases/latest` (typed as `curl.exe` in PowerShell) returns empty output, the installer times out while connecting, or the installer reports `Could not resolve host`.